# Briefing: The Postmortem in the incident-response Skill

**Where it fits.** Postmortem is Phase 4, the last phase of the incident-response skill in Anthropic's Engineering plugin (anthropics/knowledge-work-plugins). The phase delivers a blameless postmortem document, a timeline reconstruction, a root cause analysis by the 5 whys method, and action items with owners.

**Layout.** The template's header records the date, duration, severity and authors, and it sets the status to Draft. A plain-language Summary of 2-3 sentences comes first. Impact follows, listing users affected, duration of impact and business impact if quantifiable. The remaining sections are a Timeline in UTC, Root Cause, 5 Whys, What Went Well, What Went Poorly, Action Items and Lessons Learned.

**The 5 Whys.** The first question asks why the symptom occurred. Each later question asks why the previous cause occurred, and the fifth arrives at the root cause:

```markdown
### 5 Whys
1. Why did [symptom]? → [Because...]
2. Why did [cause 1]? → [Because...]
3. Why did [cause 2]? → [Because...]
4. Why did [cause 3]? → [Because...]
5. Why did [cause 4]? → [Root cause]
```

**Action items.** Follow-up work goes in a four-column table:

```markdown
| Action | Owner | Priority | Due Date |
|---|---|---|---|
| [Action] | [Person] | P0/P1/P2 | [Date] |
```

**Tone.** One of the skill's three tips defines blameless: "Focus on systems and processes, not individuals." The other two concern writing during the incident. They advise starting immediately without waiting for complete information, updating as more is learned, and keeping updates factual and free of speculation.